An integration that only uses a REST `join_url` is not a Meeting SDK embed, so a Linux developer should settle which of the two they have before anything else. For a true embed, custom UI should wait until joining or starting a meeting works stably on the default/full UI. Web, React Native and Electron, which are wrapper platforms, need additional runtime and bridge checks. These points form step one, "Confirm Integration Surface", of the Meeting SDK Linux preflight runbook in the Zoom plugin of Anthropic's knowledge-work-plugins repository.